Live-app edits in Sign in with Claude (beta) save at once, and some of them return the OAuth app to Anthropic's review. Those are a new name, a new logo, a new homepage, and a new redirect URI that the domain rules don't exempt. People can usually still sign in while the review runs. What they see is different, though: the hostname of your homepage stands in for the app's name and logo. A new homepage hostname is stricter and limits sign-in to test users until approval.